A robotics club keeps its firmware on GitHub and reaches it through a tool server that the club runs and trusts. Members want their release-notes agent to use that server without stopping for confirmation.

In Claude Managed Agents (beta) this takes two linked entries. `mcp_servers` declares the MCP server, and an `mcp_toolset` entry in `tools` carries the permission policy. The `mcp_server_name` must match the server's `name`. In Python:

```python
agent = client.beta.agents.create(
    name="Release Notes Writer",
    model="claude-opus-5-6",
    mcp_servers=[
        {"type": "url", "name": "github", "url": "https://mcp.example.com/github"},
    ],
    tools=[
        {
            "type": "mcp_toolset",
            "mcp_server_name": "github",
            "default_config": {
                "permission_policy": {"type": "always_allow"},
            },
        },
    ],
)
```

`always_allow` runs calls without a check and extends to tools that the server adds later, so reserve it for servers you trust.